**A 400 error on a request with async results**

A 400 error on a Claude Messages API request that carries async tool results can come from tool availability. The requirement applies whenever the request holds a running result, for a call in progress, or a late result, for a call made earlier. The point that counts is after the final message. There, Claude must have the wait tool available, the tool it uses to wait on async calls.